**Where is the request ID? It isn't in the JSON I saved.**

*I want to escalate a failing Compliance API call and only kept the body.*

Look in the response headers. The Claude Compliance API uses the standard Claude API error format, which has three parts: a non-2xx status code, a `request-id` response header, and a JSON body whose `error` object contains `type` and `message`.

```json
{"error": {"type": "...", "message": "..."}}
```

The value of the `request-id` header is what you should include when you escalate to support. Update your client to record that header together with the status code and body whenever a call fails.